A travel-booking startup runs its itinerary generator on Azure and passes a long-lived secret around between deployment pipelines so the service can call the Claude API. The team would prefer that the service prove who it is with the identity Azure already gives it.

Workload Identity Federation (WIF) on Claude Platform fits this goal. The Azure workload presents a JSON Web Token (JWT) issued by Microsoft Entra ID and receives a short-lived Anthropic access token in return.

At runtime the flow is:

1. The itinerary service obtains a JWT from Microsoft Entra ID.
2. It exchanges that JWT at `POST /v1/oauth/token`.
3. It receives an Anthropic access token of the form `sk-ant-oat01-...`.
4. It calls Claude with that access token.

The Entra JWT is the input to the exchange. The `sk-ant-oat01-...` token is the credential used for the calls to Claude.